A project or local settings file has limited reach over Claude Code's OpenTelemetry setup. It can supply `OTEL_RESOURCE_ATTRIBUTES` and tune export interval, timeout, and compression through variables such as `OTEL_METRIC_EXPORT_INTERVAL`. It can't enable export, pick where the data goes, or turn on content capture; for those variables, only off values are honored from such a file. If telemetry variables placed in project settings have no effect, move them, including `CLAUDE_CODE_ENABLE_TELEMETRY`, to your shell, user settings, or managed settings.